Two methods in Anthropic's TypeScript SDK reach POST /v1/messages, and two reach POST /v1/messages/count_tokens. For each path, one method lives under `client.messages` and the other under the beta namespace, where return types carry a `Beta` prefix. A result typed `BetaMessage` comes from `client.beta.messages.create`, and one typed `BetaMessageTokensCount` comes from `client.beta.messages.countTokens`.

```ts
// POST /v1/messages
client.messages.create({ ...params })           // Message
client.beta.messages.create({ ...params })      // BetaMessage

// POST /v1/messages/count_tokens
client.messages.countTokens({ ...params })      // MessageTokensCount
client.beta.messages.countTokens({ ...params }) // BetaMessageTokensCount
```